A QA engineer debugs a test-writing setup in which a main agent hands work to several subagents. To learn which subagent received each approval, he keeps a side spreadsheet and matches rows by time.

Managed Agents sessions on Amazon Bedrock record the routing. On `user.tool_confirmation` and `user.custom_tool_result` events returned by the beta List Events endpoint, the server sets `session_thread_id` to the subagent thread that the event was routed to. Thread ids start with `sthr_`. The field is omitted when the event was routed to the primary thread, so his script reads a missing value as "primary" and not as lost data.

```json
{
  "type": "user.tool_confirmation",
  "id": "sevt_01ZyXwVuTsRqPnMkJhGfEdCb",
  "result": "allow",
  "sent_by": null,
  "tool_use_id": "sevt_01AbCdEfGhJkMnPqRsTuVwXy",
  "session_thread_id": "sthr_01ZyXwVuTsRqPnMkJhGfEdCb"
}
```